**How many times must a cached prompt be reused before Claude's prompt caching pays for itself?**

Once for the 5-minute cache, and twice for the 1-hour cache.

Count in units of the model's base input price, using a model such as Claude Sonnet 4.6, whose cache reads cost 0.1x. Sending the same content uncached twice costs 2 units. A 5-minute write (1.25x) plus one read totals 1.35, so one read already saves money. A 1-hour write (2x) plus one read totals 2.1, slightly more than not caching. A second read brings it to 2.2, against 3 for three uncached sends.

Read prices vary by model, from 0.025x to 0.1x base input, but these break-even counts of one read and two reads stay the same.